# Annotated TypeScript types for the `anthropic_access` activity

An `anthropic_access` activity is what Access Transparency writes to the Compliance API Activity Feed when Anthropic personnel view covered content. This hand-written, partial TypeScript type models its times, resource and ownership fields.

```typescript
type AccessEvent = {
  id: string;
  created_at: string;
  accessed_at: string;
  resource_details: {
    type: string;
    id: string | null;
    parent?: string | null;
  };
  organization_id: string;
  organization_uuid: string;
  workspace_id?: string | null;
  workspace_uuid?: string;
  transparency_log_leaf_index?: number;
  user_profile_id?: string;
};
```

**Times.** Both are RFC 3339 strings. `accessed_at` is when the view took place and might be earlier than the event's appearance in the feed. `created_at` is when Anthropic recorded it; the event usually becomes visible shortly afterward, though it can lag.

**Resource.** `type` is kept as a plain string because `message` is the only value today and more can be added. The `id` may be null. `parent` is `null` or left out until resources with parents are supported.

**Ownership.** The organization comes in a tagged form (`org_...`) and a UUID form. `workspace_id` is a string or null, and the type also tolerates a missing key.

**Conditional fields.** `workspace_uuid` is there when the access was scoped to a workspace. `user_profile_id` (`uprof_...`) is there when the content was created under a user profile. `transparency_log_leaf_index` is there when the event has a leaf in the transparency log (beta), the organization's append-only, signed record of events. That log's leaf fields exclude `workspace_uuid`, so an inclusion proof says nothing about it.